**Q: I'm new to this. What's the least I have to write to define a Claude Managed Agents agent in Terraform?**

Use the `anthropic_beta_agent` resource from the Anthropic Terraform provider, whose source address is `anthropics/anthropic`. The provider is in public beta, so breaking changes may require updates to your configuration. This resource manages a Managed Agents `agent`, and just two arguments are required: `model`, which identifies the model, and `name`, a human-readable name for the agent. Everything else, including the system prompt and the tools, is optional.

```terraform
resource "anthropic_beta_agent" "example_beta_agent" {
  model = {
    id = "claude-opus-5-5"
  }
  name = "My First Agent"
}
```

Running `terraform init` installs the provider from the Terraform Registry for a configuration that uses `source = "anthropics/anthropic"`.